**Template: the message an AWS engineer sends to the Anthropic admin**

An engineer who requests end-customer zero data retention (ZDR) for an Amazon Bedrock account may not be the admin who can accept Anthropic's terms. In that case the engineer uses the AWS CLI, which returns an `applicationToken` to put in a link:

```bash
aws iam enable-outbound-web-identity-federation

aws bedrock start-trusted-access-program-account-application \
  --program-identifier anthropic-zdr-platform \
  --region us-east-1
```

The link travels as a secret, together with the AWS account ID, the organization to sign in to, and the linking instructions.

> **Link (works for an hour):** `https://portal.anthropic.com/partner-login/aws#applicationToken=<application token>`
> **AWS account ID:** (fill in)
> **Organization:** (fill in)
>
> Once the Verification Portal opens, you have 10 minutes for these steps:
>
> 1. Sign in to the organization above. Do it again even when your browser has a session.
> 2. Link the AWS account, including when it already appears as linked to this organization. Pick **Customer use** if the portal asks about the account's purpose.
> 3. Accept the **Platform Zero Data Retention terms**. If we have accepted them already, the link alone completes your part.
>
> Tell me if the account is linked to a different organization. If our user profiles live in that one, I will request access in AWS again so that you can sign in there. If they don't, or if no terms appear, we contact our Anthropic account team.

One check comes before the engineer requests access. If the named organization has Legacy ZDR and also serves end customers on Claude Platform, the admin's acceptance turns on ZDR there, in every workspace without 30-day retention. That traffic has to be separated first.